**Q: My CLAUDE.md says "run Prettier after every file edit." That should be enough, right? I noticed one file didn't get formatted and assumed it was a fluke.**

It was not really a fluke. In Claude Code, an instruction written in CLAUDE.md gets followed most of the time, but sometimes Claude won't carry it out. That occasional miss is what you saw.

A hook closes the gap. Hooks are commands that Claude Code itself runs at set points in its lifecycle, and they fire every single time with no exceptions. Move the Prettier step into a hook and each edit gets formatted. The general rule for Claude Code is that when something has to happen without fail, you put it in a hook instead of a prompt.